Every call that Marek's C# application makes through Anthropic's Google Cloud client is wrapped in a hand-written timer that logs a start and an end. He wrote the wrappers so that he could see those calls next to the rest of a request's path, and he is tired of keeping them up to date.

The Anthropic C# SDK's Anthropic.GoogleCloud package gained native support for OpenTelemetry tracing in version 0.2.0, released on 2026-10-14. With native support, the client itself produces spans, the records of individual operations that make up a trace. According to that release, an application received those spans by adding the `com.anthropic.sdk.csharp*` source to its tracer provider. The tracing could be turned off by initializing the client with `OpenTelemetry = false` or by setting `ANTHROPIC_OPEN_TELEMETRY=false`. Marek needs the release that introduced this support before he can retire his timers.